A runbook author at a ski resort is documenting the lift-status agent's server and wants both spellings of `health.check_interval`: the one for the YAML file and the one for the environment. She would rather learn the rule than look up each name.

Self-hosted Claude Managed Agents derives both from the key. Each dot in a key is one level of nesting in the settings file. Just as `server.addr` is the `addr` key in the `server` section, her setting is written like this:

```yaml
health:
  check_interval: 60s
```

The environment variable's name is `CMA_`, then the key in capitals, with two underscores in place of each dot. That gives `CMA_HEALTH__CHECK_INTERVAL`, and `server.addr` gives `CMA_SERVER__ADDR`. Most settings have such a variable, but those marked "File only" have none.